# How to write a test request for fast mode on the Claude API

Fast mode can be considered when a Claude API application needs a shorter wait, but it costs money, and so does timing it. A short written request gets both costs in front of the person who approves spending.

1. **Open the live documentation.** Take fast mode's availability, parameters, limits and price from its current page. Take dollar figures from the current pricing page. If a page cannot be loaded, say so. Without verified figures, give no numbers and size the change only as largest, medium or small.
2. **Put two amounts side by side.** State what a task costs today and what fast mode would add per task. This comparison comes before measurement or adoption. If a cost limit is already set, say whether fast mode fits it, with its price.
3. **Price the test itself.** Collect token counts from the application's logs or from its code and combine them with the published pricing. Marking the result "estimated" is fine for a first answer. Get approval before running anything.
4. **Describe the run in one line.** It names what will run, the number of requests, the rough duration, and the credential variable and base URL, which are checked against the application's own config or code.

A template for the last step:

```text
Run: <current setup and fast mode, same tasks>; requests: <count>; time: about <duration>; credential variable: <name>; base URL: <URL>
```

Someone who has already named a testing budget needs only that line.